Zoho Books feeds the cash-flow-snapshot skill in Anthropic's small-business plugin through five calls. Cash comes from `list_bank_accounts`, summing `current_balance` across active accounts. Accounts receivable comes from `list_invoices` with `status=unpaid` and each invoice's `due_date`, and `response_option=1` returns the summed balance. Accounts payable is made up of open `list_purchase_orders` plus `list_expenses` with `status=unbilled`. The organisation record is read with `get_organization`.